**Customizing the "skipped" message for browser calls**

*I'd like to be more helpful and tell Claude something like "skipped because the click missed." Any harm in writing my own explanation?*

Keep the fixed wording. With the browser use tool, a call skipped after an earlier failure in the same turn has a required answer. Its `tool_result` carries three things: `is_error`, the `toolset_name` from that call, and exactly this text:

```
Not executed: an earlier action in this turn failed.
```

The tool runner in Anthropic's Python and TypeScript SDKs sends this same answer for the browser toolset (in beta), so a hand-written loop should match it character for character. Storing the string in a constant such as `NOT_EXECUTED` helps. The failed call has its own error result, where Claude reads the message of a `ToolError` your driver raised.